`assistant` messages that sit before the final entry of `messages` can be written by the developer, since the Claude Messages API doesn't require that Claude produced them. The Python value below uses a hand-written "Hello!". The last position is different: an `assistant` message there is a prefill, text that Claude continues. Claude 4.5 and earlier models accept a prefill unless retired on the platform in use, and all other models return a 400 error.

```python
messages=[
    {"role": "user", "content": "Hello, Claude"},
    {"role": "assistant", "content": "Hello!"},
    {"role": "user", "content": "Can you describe LLMs to me?"},
]
```